The highest confidence in a support research task goes to official internal material. That means product docs, runbooks, FAQs and policy documents from a knowledge base when it is connected; internal documents, specs, guides and past research kept in cloud storage; and feature timelines and priorities on the internal-facing product roadmap. Anthropic's customer-research skill, found in the customer-support plugin, groups all of this as Tier 1 of its five search tiers.